An empty usage credits balance, or an organization that has reached its overall monthly spend limit, causes Code Review in Claude Code to skip a pull request's review. An Owner fixes this by adding usage credits or by raising the overall limit. Both situations produce the same phrase in Claude's skip comment on the pull request: "has no extra usage available to pay for this review".